# Q&A: Unresolved Problems With the Zoom Windows Meeting SDK

These questions concern the "Common Issues & Troubleshooting Checklist" for the Zoom Windows Meeting SDK. That checklist ships with the partner-built Zoom plugin for Claude, in the GitHub repository anthropics/knowledge-work-plugins.

**I've worked through every build, authentication, join and video checklist for my Zoom Windows Meeting SDK app, and it's still broken. What do I try next?**

The Windows Meeting SDK "Common Issues & Troubleshooting Checklist" in the partner-built Zoom plugin (anthropics/knowledge-work-plugins on GitHub) offers five fallback steps under the heading "Still Having Issues?". In order, they are:

1. Check the SDK logs in `%APPDATA%\Zoom\logs\`.
2. Enable debug output by adding `std::cout` to all callbacks.
3. Verify the SDK version, since different versions have different requirements.
4. Review a working example, which is the complete code in the Authentication Pattern document.
5. Check the Zoom Developer Forums at https://devforum.zoom.us/.

The first four steps are checks on your own setup and code, and the fifth sends you to Zoom's developer forums.

**The SDK writes its logs next to my executable, right? That's where I copied `sdk.dll`.**

That is not where the Zoom plugin's Windows Meeting SDK troubleshooting checklist sends you. When a problem persists, it says to check the SDK logs in this folder:

```
%APPDATA%\Zoom\logs\
```

The executable's directory matters for a different reason. In its linker-error checks, the same checklist asks that `sdk.dll` sit in the same directory as the executable or in PATH. The logs are a separate matter, and reading them in `%APPDATA%\Zoom\logs\` is the first of the five fallback steps for unresolved Zoom Windows Meeting SDK problems.

**Hi! I'm fairly new to this SDK. My app compiles fine, but I honestly can't tell what's going on once it runs. Is there a simple way to get some debug output?**

There is, and it uses plain C++ console output. For a Zoom Windows Meeting SDK application, the Zoom plugin's troubleshooting checklist recommends adding `std::cout` statements to all callbacks. Callbacks are the methods you implement for the SDK's event interfaces, such as `IAuthServiceEvent` and `IMeetingServiceEvent`. The recommendation covers every callback rather than a chosen few. It is the second fallback step, listed as "Enable debug output", directly after checking the SDK logs. If the callbacks never fire at all, the related Windows Message Loop document (`windows-message-loop.md`) is the one that explains why.

**Am I right that troubleshooting advice for this SDK can depend on which release I have installed?**

Yes. Verifying the SDK version is the third fallback step in the Zoom plugin's Windows Meeting SDK troubleshooting checklist, and the stated reason is that "Different versions have different requirements". The checklist itself is based on Zoom Windows Meeting SDK v6.7.2.26830, so compare that number with the release in your project. Version problems also appear in the checklist's error tables. `LoginFail_SDKNeedUpdate` (login error code 5) means the SDK version is unsupported. Code 102011 means the client version is lower than the minimum required, and 102012 means it is higher than the maximum allowed. For those last two codes, the listed solution is to download the latest SDK.

**Still stuck on the Windows SDK. Where else can I look for help?**

Go to the Zoom Developer Forums at https://devforum.zoom.us/. The Windows Meeting SDK troubleshooting checklist in the partner-built Zoom plugin directs developers with unresolved problems there as the last of its five fallback steps. It comes after checking the SDK logs, enabling debug output, verifying the SDK version and reviewing a working example. The same address appears in the checklist's guidance for file signing error `105035`, which is caused by re-signing or adding new signatures to protected SDK files. If that error persists without any re-signing, the advice is likewise to visit the forum.